`schedule` is the field of a Managed Agents (beta) deployment that describes its timing. In the example response of the Claude API's List Deployments endpoint, it has `type: "cron"`, a cron `expression` of `0 9 * * 1-5` and a `timezone` of `America/Los_Angeles`. It also reports a `last_run_at` timestamp and an `upcoming_runs_at` array of upcoming run times.

```json
"schedule": {
  "expression": "0 9 * * 1-5",
  "timezone": "America/Los_Angeles",
  "type": "cron",
  "last_run_at": "2026-03-16T16:00:09Z",
  "upcoming_runs_at": ["2026-03-17T16:00:00Z", "2026-03-18T16:00:00Z"]
}
```